# Troubleshooting: List Memory Versions on Amazon Bedrock returns `content: null`

**Applies to:** the Claude API's beta List Memory Versions endpoint on Amazon Bedrock, which lists the recorded changes (versions) of the memories in a memory store.

**Symptom.** You send a GET to `https://bedrock.$AWS_REGION.amazonaws.com/anthropic/v1/memory_stores/$MEMORY_STORE_ID/memory_versions`, with your AWS region in the host and your store ID in the path. The versions come back without text:

```json
{
  "content": null,
  "content_sha256": "ba7936d94c84d948a2232088f78228f175df6a8353b2d5bc9228eee5794a0024",
  "content_size_bytes": 28
}
```

**Cause.** The request has no `view` query parameter. That parameter decides whether `content` is included, and list operations default to `view=basic`, which sets `content` to `null`. The digest and byte size above are still filled in, so this version does have 28 bytes of content that the basic view withholds.

**Fix.** Add `view=full` to the query string. A page then holds at most 20 versions.

**If `content` is still `null`.** Two other cases produce it, and the version's remaining fields tell them apart. Each object has `type: "memory_version"` together with `id`, `content`, `content_sha256`, `content_size_bytes`, `created_at`, `created_by`, `memory_id`, `memory_store_id`, `operation`, `path`, `redacted_at` and `redacted_by`.

| Case | What to check | Digest and size |
|---|---|---|
| Basic view only | `view` omitted or set to `basic` | Filled in |
| Deletion | `operation` is `deleted` | `null` |
| Redaction | `redacted_at` holds a time and `path` is `null` | `null` |

In the deletion and redaction cases, `content` is `null` whichever view you request.